A city bike-share operator deployed the connector between Claude and its fleet server with `kubectl apply`. The developer heard that certificates for this connector renew daily, so he plans to leave them alone.

That renewal does not apply to him. In an MCP tunnel for Claude Enterprise, every `kubectl apply` install uses the **Your own server certificate** option. Under this option he sets the expiry date of the server certificate, and he also sets the expiry date of the certificate authority (CA) behind it.

Both deadlines are his to meet. He renews the server certificate himself before it expires, and he replaces its CA before that date arrives. He skips the daily renewal check, which belongs to installs that use a setup token or their own CA. Requests through the tunnel fail if either credential lapses, so each gets a reminder.